**Q: Source IPs for Anthropic's tool calls to my MCP server?**

There are two fixed IPv4 ranges:

```text
160.79.104.0/21
153.61.208.0/20
```

Anthropic calls these its outbound IP addresses, because they are where it sends requests from when it contacts your systems. A tool call to your MCP server is one example. On your side of the connection, the same requests count as incoming traffic, so any allow rule belongs with the rules that govern connections arriving at your server. On Claude Platform on AWS and some other clouds and regions, certain calls come from unlisted addresses that can change.